Six weeks after their last session, a freelancer reopens a tax-estimate chat and gets an error. The app's retry loop resends the identical request five times, and every attempt fails.

The request names a container that no longer works. In the Claude API's code execution tool, the sandbox where Claude runs code and keeps files expires 30 days after creation. An expired container can't be reused: a request that references it returns an error instead of restoring it, so retrying with the same ID changes nothing.

The remedy is to send the request again without the `container` parameter, which provides a new container. In the Python SDK:

```python
response = client.messages.create(
    model="claude-opus-5-6",
    max_tokens=4096,
    messages=[{"role": "user", "content": "Compute 25% of 48,200 and save it to /tmp/estimate.txt"}],
    tools=[{"type": "code_execution_20250825", "name": "code_execution"}],
)
```

The app then stores `response.container.id` in place of the old ID.